**`syntax error near unexpected token` and `< was unexpected at this time.` during a Claude Code install**

Both errors mean the Claude Code install URL returned a web page instead of the install script. Bash or Zsh quotes the page's first line:

```text
bash: line 1: syntax error near unexpected token `<'
bash: line 1: `<!DOCTYPE html>'
```

Windows CMD prints its error and then the returned HTML:

```text
< was unexpected at this time.

C:\Users\you><!DOCTYPE html>...
```

CMD shows the first line in your system language, so identify this failure by the HTML after it.